**I'd like to loop over everybody in my session with the Zoom Video SDK for Linux. I believe I have to go through the session object to get users. Is that how it works?**

Yes. In the Zoom plugin's singleton-hierarchy guide (anthropics/knowledge-work-plugins), users sit at Level 3 of the SDK's object hierarchy, beneath the session. Each one is an `IZoomVideoSDKUser`, reached via `getSessionInfo()`:

```cpp
IZoomVideoSDKUser* myself = video_sdk_obj->getSessionInfo()->getMyself();

IVideoSDKVector<IZoomVideoSDKUser*>* users = video_sdk_obj->getSessionInfo()->getAllUsers();

for (int i = 0; i < users->GetCount(); i++) {
    IZoomVideoSDKUser* user = users->GetItem(i);
    const char* name = user->getUserName();
}
```

`getMyself()` returns the current user. `getAllUsers()` returns an `IVideoSDKVector<IZoomVideoSDKUser*>*` that includes you, and you walk it with `GetCount()` for the size and `GetItem(i)` for each entry.